**Q: I set a default font for my whole docx-js document, so the headings are covered and I can leave their styles alone, correct?**

Not according to Anthropic's docx skill. With docx-js (the `docx` npm package), every heading level you use (`title`, `heading1`, `heading2` and so on) should be styled in `styles.default`. Each needs its own font even when a document default exists, `before` and `after` spacing even if 0, and `keepNext`, because the built-in styles set none of them:

```js
heading1: { run: { font: "Arial", size: 32, bold: true }, paragraph: { spacing: { before: 240, after: 120 }, keepNext: true } }
```

A table of contents adds a further rule: headings must use the built-in `HeadingLevel.*`, and custom heading styles won't appear unless `outlineLevel` is set.